**Q: Claude Desktop on 3P, marketplace credential helper script. What should it output? Some repos are on GitHub, one's on Bitbucket Data Center.**

The helper, the executable set in `credentialHelper`, prints the credential to stdout. For GitHub, GitLab, and Azure DevOps, a bare token works: Claude Desktop sends it as the git password for `x-access-token`. A `url` marketplace (served over HTTPS) receives it as `Authorization: Bearer <token>`.

Hosts that need a particular username take two lines. For Bitbucket Data Center:

```
username=x-token-auth
password=<token>
```

A GitLab deploy token uses `gitlab+deploy-token-N` as the username. A `url` source gets this pair as HTTP Basic.

To send a bearer header, print:

```
authtype=Bearer
credential=<token>
```